The Lightbringer plugin for Claude, used for patent and invention management, limits its access to the user's authenticated Lightbringer organisation. That scoping is done via OAuth, an authorisation protocol. Consent is split in two: reading has its own consent and writing has its own, so the two kinds of access are consented to separately.